Claude Cowork can be given one location from which to pull context and to which it returns finished work. Two kinds of place can serve: a Project, created from Projects in the sidebar, or, for people using the Claude desktop app, a folder on their computer. To make the choice, the user selects Work in a folder in the chat bar.